In the Adaption plugin for Claude, each tool that spends credits supports an estimate mode. Six kinds of operation spend credits: adaptation, augmentation, translation, localization, generation and training. Estimate mode lets Claude show what an operation will cost before anything is launched, so the user sees the figure ahead of the run.